Two AI trials are under way at an engineering consultancy, and Noor, who handles internal communications, notices that neither team knows what the other has learned. She wants a regular format for sharing that goes further than a status email. Anthropic's Enterprise AI Transformation Guide suggests creating structured opportunities for cross-functional learning, which accelerate the transfer of insight across the organization. Its example is a monthly "AI Showcase" where pilot teams highlight their projects.

The guide says that these sessions should include three things: live demonstrations of AI capabilities, before-and-after comparisons of work processes, and open discussion about challenges encountered and solutions discovered. Noor's agenda follows from that list. Each month, a pilot team shows the tool running, sets the old way of working beside the new one, and talks openly about what went wrong and how it was solved.